**Handling flagged messages with your own tools and storage**

Listing Safety Cases, reading the messages flagged in them and submitting a team's response from in-house tools is done through the Safety Cases API. The organization's team does this review because Anthropic Human Review stays off at all times in this arrangement, while automated safety monitoring finds the cases. Encrypted prompt and response copies, termed Sealed Safety Data, go to storage that the organization owns. The Messages API feature covering all of this, with Zero Data Retention (ZDR) on Claude's most capable models for eligible organizations, is Enterprise Frontier Safeguards.